An IT administrator keeps an inventory of everything the company's staff add to Claude. A colleague from the controlling team has asked to connect a financial planning product, and the administrator's form has one field left to fill: what exactly does this add-on bring with it, by name?

The request concerns Jedox, AI-driven FP&A (financial planning and analysis) and performance management software, which appears as a plugin in the Claude marketplace. Under the heading "Tools", the Jedox listing names three tools:

```
create_trial
gateway_status
get_trial
```

Two of the names, `create_trial` and `get_trial`, contain the word "trial", and the third is `gateway_status`. The administrator copies all three into the inventory in lowercase with underscores, exactly as the Jedox listing at https://claude.com/marketplace/plugins/jedox writes them, and records the tool count as three.